**Q: Our in-house HTTP helper has one `credential` setting and always writes it to `x-api-key`. We're about to feed it OAuth tokens for the Claude API as well. Any changes needed?**

Yes, the helper has to pick the header by credential type. An OAuth bearer token placed in `x-api-key` is rejected by the Claude API with 401 `authentication_error`. The token belongs in the `Authorization` header, prefixed with `Bearer`:

```
Authorization: Bearer <token>
```

This form is the one that fails:

```
x-api-key: <token>
```

Add a branch so that OAuth tokens go out as `Authorization: Bearer <token>` and never through `x-api-key`. A 401 is not retryable, so if the helper has retry logic, repeated attempts with the token in the wrong header won't get through.